**Where Tres Finance org data lands before ERP rules are drafted**

Five text files hold an organization's fetched data, all under `data/<org_name>/` in the working directory. `org_info.txt` records the org name, display name, and cost basis mode taken from the `viewer` query; `wallets.txt`, `chart_of_accounts.txt`, and `existing_rules.txt` cover wallets, accounts, and current rules; and `transaction_profile.txt` can be left out when the user asks. This layout is prescribed by `tres-erp-rule-suggestions`, a skill in the TRES Finance plugin for Claude Code.